`SELF_HOSTED_AGENT_PROXY_STRIP_HEADERS` holds comma-separated names of more request headers for Claude Code's self-hosted Agent Proxy to remove before it forwards a request. It has no default. A name that ends in `*` stands for a prefix. One use concerns identity headers: when a sign-in proxy or load balancer in front of the Agent Proxy adds headers that identify a user, such as `X-Forwarded-User`, list them in this variable.

```bash
# X-Example-* is a placeholder that shows the prefix form
export SELF_HOSTED_AGENT_PROXY_STRIP_HEADERS='X-Forwarded-User,X-Example-*'
```